The IT team at a law publisher is writing a seat-review tool that flags people who rarely use Claude. An engineer objects that she opened Claude Code on a day when she does not seem to have counted, and the team needs the actual rule.

The Claude Enterprise Analytics API counts a user as active for a day when at least one of three conditions holds:

- The user sent one or more chat messages in Claude.
- The user had a Claude Code session, local or remote, associated with the Claude Enterprise organization, and it included tool use or git activity.
- The user had a Cowork session with tool use or message activity.

A Claude Code session with neither tool use nor git activity does not meet the second condition. The team can print these three conditions in the tool so that reviewers read the counts correctly.